**Which token identifies the user?**

Two tokens come back when a back end redeems an authorization code in Sign in with Claude, a beta service, and signing someone in takes just one of them. The `access_token` can be ignored for that purpose. It arrives alongside `token_type` (`Bearer`), `expires_in` (for example 3600) and `scope`. The user's identity is in `id_token`, whose claims are trustworthy only after validation. With `response` as the Python `httpx` reply from the token endpoint:

```python
response.raise_for_status()
# Validate the ID token before you use its claims
return response.json()["id_token"]
```